**Q: Hi! I'm fairly new to our Claude Enterprise setup, and a colleague mentioned that an admin changed the setting that limits connectors to verified domains. Is there an event I can search for to confirm that?**

There is. Search the Claude API's compliance activities feed (`GET /v1/compliance/activities`) for the type `org_connector_domain_guard_updated`, whose object name is `OrgConnectorDomainGuardUpdated`. It records that an Enterprise admin changed whether connectors are restricted to verified domains. The activity carries a boolean field named `enforced`, along with `actor` and the optional `created_at`. You can filter the feed to this type with the `activity_types[]` query parameter:

```
GET /v1/compliance/activities?activity_types[]=org_connector_domain_guard_updated
```